Halfway through debugging a hiking-trail guide generator in a notebook, a developer wants one line per AI worker showing who it is and what state it is in.

Claude Managed Agents (beta) gives each agent in a multiagent session a session thread, and the Python SDK lists them by session ID:

```python
for thread in client.beta.sessions.threads.list(session.id):
    agent = thread.agent
    label = agent.type if agent.type == "advisor" else agent.name
    print(f"[{label}] {thread.status}")
```

The label is the agent's type for an advisor and the agent's name otherwise. The full list contains more than the trail helpers, because the primary thread is in it too. Its `parent_thread_id` is `None` in Python (`null` in the API), and every other entry is a child thread. Checking that field shows which printed line is the primary thread.